A tooling developer maintains six small Claude Code plugins in one directory, each in its own subfolder. She creates and deletes experimental ones all afternoon and is tired of restarting to make a session reflect what is on disk.

The `--plugin-dir` flag fits this layout. Claude Code 2.1.265, released September 8, 2026, added support for pointing that flag at a folder of plugins:

```
claude --plugin-dir ./my-plugins
```

Each child folder that has a manifest loads as a plugin, so the manifest is the condition for a subfolder to be loaded. Children that are added or removed while Claude Code is running are picked up as well. She can drop a seventh plugin folder with its manifest into `my-plugins` mid-session, or delete one, and the running session picks up the change.